**Refactoring log: a Go summarizer stops printing and starts collecting**

A batch program built on the Claude API Go SDK used to print streamed text to the terminal. It now has to hand the finished reply to another function. The Go stream has no `GetFinalMessage()`, so the reply is accumulated from the events.

*Change 1: move the request into a variable.* The values stayed as they were: `claude-opus-5-6` as the model, `MaxTokens` of 64000, and a `Messages` slice of type `[]anthropic.MessageParam` whose user turn puts `anthropic.NewTextBlock` inside `anthropic.NewUserMessage`.

*Change 2: declare a container.* An empty `anthropic.Message{}` now appears above the loop, so that it exists before the first event arrives and remains in scope afterwards.

*Change 3: replace the loop body.* The type switches that searched for text were removed. Every event goes to `message.Accumulate`, which returns an error that is tested on each pass.

*Left untouched:* `defer stream.Close()` stays on the line after the stream is created, and the `stream.Err()` test stays after the loop. Printing and accumulating both use these two statements.

```go
params := anthropic.MessageNewParams{
    Model:     "claude-opus-5-6",
    MaxTokens: 64000,
    Messages: []anthropic.MessageParam{
        anthropic.NewUserMessage(anthropic.NewTextBlock("Summarize this changelog: ...")),
    },
}

stream := client.Messages.NewStreaming(ctx, params)
defer stream.Close()
message := anthropic.Message{}
for stream.Next() {
    if err := message.Accumulate(stream.Current()); err != nil { log.Fatal(err) }
}
if err := stream.Err(); err != nil { log.Fatal(err) }
```

Once the last check has passed, `message.Content` holds the complete response, and the program passes it on.